**Linking in the Zoom Meeting SDK CMakeLists.txt template**

The CMakeLists.txt template in the partner-built Zoom plugin's Meeting SDK Linux reference (anthropics/knowledge-work-plugins) links its `meetingSDKDemo` executable against the GLib and GIO libraries, gcc_s, gcc, meetingsdk, glib-2.0, curl and pthread. Three of its link directories point into the SDK folder, two of them under `qt_libs`.

```cmake
link_directories(${CMAKE_SOURCE_DIR}/lib/zoom_meeting_sdk)
link_directories(${CMAKE_SOURCE_DIR}/lib/zoom_meeting_sdk/qt_libs)
link_directories(${CMAKE_SOURCE_DIR}/lib/zoom_meeting_sdk/qt_libs/Qt/lib)

target_link_libraries(meetingSDKDemo ${GLIB_LIBRARIES} ${GIO_LIBRARIES})
target_link_libraries(meetingSDKDemo gcc_s gcc)
target_link_libraries(meetingSDKDemo meetingsdk)
target_link_libraries(meetingSDKDemo glib-2.0)
target_link_libraries(meetingSDKDemo curl)
target_link_libraries(meetingSDKDemo pthread)
```